**Q: We want to break our remote session export down by product. Which field in the Claude Compliance API tells Slack sessions apart from Cowork ones?**

Use `product_surface`, which identifies the product that created the session. On remote sessions, returned for Claude Enterprise organizations by `GET /v1/compliance/apps/sessions/remote`, these values apply:

- `claude_tag` marks Claude Tag sessions started in Slack.
- `cowork_remote` marks Cowork sessions in the cloud, including sessions started on claude.ai web or mobile and cloud runs of Cowork scheduled tasks.
- `claude_projects` marks sessions in the new projects experience.

The field's type is string or `null`, so your grouping logic needs to handle sessions with no value.